An index to the Claude Platform documentation exists in a form optimized for large language models (LLMs). Finding it takes only the domain and a file name, since it is published at the root of platform.claude.com. The file in question is llms.txt, and a developer can point to it with the address https://platform.claude.com/llms.txt.